An investor reviewing HR technology companies asks two questions of each: what does AI do in the product, and what does it do for the team that builds it? Salim Jernite, Chief Product Officer at the frontline workforce management platform Fountain, answered both in Anthropic's case study. On the product, he said: "Claude enables real-time candidate screening, automated document generation, and sentiment analysis at a scale that wasn't possible before." On development, he said Fountain's team, partnering with Anthropic, is using AI tools like Claude Code to develop products and features at a much faster pace, "to the extent that we're able to launch production-ready features in days instead of weeks." Both statements are Jernite's own account of Fountain's results.